No configuration keeps a single sandbox alive for a three-hour job when self-hosted Claude Managed Agents runs on Kubernetes or Docker Compose. After roughly 60 minutes the sandbox, where the agent executes its tool calls, is stopped, even with a turn in progress, and the turn moves to a fresh sandbox. An operator has no value to adjust, because this cutoff, called the 1-hour limit, cannot be changed by any setting.